**Finance wants "cost per resolved ticket" for our Claude support bot. How do I get there from raw API responses?**

Treat each ticket as a task and total the cost of every request it made. Each Claude API response has a `usage` object with five token counts, each priced at its own rate: uncached input, 5-minute cache writes (1.25x the input price), 1-hour cache writes (2x), cache reads, and output. The Usage and Cost Analytics API reports the aggregate.

Two cases change the rates. When `usage.speed` is `"fast"`, use the fast mode rates. On Claude Haiku 5.5, pick the rates by each request's prompt length, counting cache reads and writes toward that length. If the advisor tool (beta) or compaction is enabled, sum over `usage.iterations`, since the top-level totals omit some tokens.